Kwame leads a small JavaScript team, and everyone complains about the same thing: Claude Code keeps asking for permission to run the test suite or check the repository's state, many times a day, and the answer is always yes.

Claude Code lets you allow specific commands in `.claude/settings.json` so that Claude doesn't ask each time. This is meant for trusted commands, and the two that bother Kwame's team are typical examples:

```bash
npm test
git status
```

Once these are allowed, Claude runs them without a prompt. Claude Code settings can be scoped from organization-wide policies down to personal preferences, so a choice like this can be made broadly for an organization or narrowly by one developer for their own work.